**Reading a block type that the installed C# SDK has no enum member for**

A content block can carry a type string that the installed Anthropic C# SDK doesn't list in its enum. In v13 (Claude API version `2026-10-21`) that string is still readable through `block.Type.Raw()`. For types the SDK does know, compare enum members instead of the string literals used in v12, such as `"tool_use"`; the method that returns the member is `Value()`:

```csharp
if (block.Type.Value() == ContentBlockType.ToolUse) { }
```